An address with a path, a query string, a trailing slash, a non-standard port or an uppercase host name will not be accepted when connecting a Claude Tag gateway. The required form, for example `https://gateway.example.com`, holds even for an admin who bypasses the test that normally follows registration, which is possible by recording a reason. According to the `anthropics/claude-tag-wif-gateway-sample` README, that test is the connection check, run by the console after the audience address is registered.